A learner who wants to see how Model Context Protocol (MCP) clients and servers cooperate can do so by building a small working system that contains both. Claude Academy takes this approach in its course "Building with the Claude API", where the system is a Python chatbot operated from the terminal. Through its command-line interface, a user works with a set of documents. This CLI-based chatbot is the course's MCP project, and its purpose is to make the interaction between client and server understandable through practice.